The Claude Help Center article "How to get support for Claude for Government" explains how Claude for Government admins contact Anthropic Support. It is hosted outside of Claude for Government's FedRAMP boundary. For that reason it opens with a warning: do not share sensitive information with Anthropic's AI support bot. Admins seeking help should leave such information out of their messages to the bot.